A lawyer who has spent her career reviewing targets' documents joins a company that is about to be sold. Her first assumption is that the work is what she already knows, run in the opposite direction.

The cold-start-interview skill in the corporate-legal plugin, from Anthropic's claude-for-legal repository, takes a different view: "Sell-side posture is not buy-side reversed." Sell-side means acting for the seller, and buy-side means acting for the buyer. According to the skill, on sell-side counsel is anticipating the buyer's findings and managing outward information flow, not reviewing inbound documents.

The skill tells Claude to flag this distinction if sell-side is active. She sets the side for this particular sale with `/corporate-legal:cold-start-interview --new-deal`, the M&A module's per-deal interview, which asks whether the deal is buy-side or sell-side.